**Too many reminders can look like prompt injection**

Text that keeps appearing after tool results can be taken for a prompt injection by Claude Sonnet 5.5. This matters for Claude API agent loops that append a progress-update reminder following the tool results when the agent has been silent, a pattern in beta. When two or three reminders have gone out and the turn is still quiet, no more should be sent. The Python example from Anthropic enforces this cap by checking `reminders < MAX_REMINDERS`, where `MAX_REMINDERS` is 3.